Site reliability engineer Joaquim starts each on-call shift by clicking through the same dashboards. When an alert fires, nobody looks into it until someone in Slack asks what is going on, and the digging begins only then.

Claude Tag, Claude working in Slack, has a use case for on-call and SRE teams called "Watch monitors and alerts". Claude checks dashboards on a schedule and investigates alerts before anyone asks. It needs a monitoring connection, meaning an admin has linked Datadog, Sentry or PagerDuty for the channel. Joaquim can verify what is linked by posting `@Claude what can you access from this channel?` in the on-call channel, and an admin can add a missing tool. Routines, which turn any Claude Tag use case into a scheduled job, cover the recurring dashboard check.